**`sshHostCommands` machines and automatic connections**

An `sshHostCommands` entry lets Claude Desktop run your tool to create a remote machine, and Desktop can later connect to that machine on its own, with nobody at the computer. If your tool gives an old host name to a new machine, a message that a user sent while the host was unreachable can go to the new machine. Have users stop using a machine in Desktop before your tool deletes it.